**One setting for all tools, exceptions for a few**

A developer on a lab's spreadsheet-analysis assistant wants most built-in tools available and two of them off. He expects to list every tool by hand with the same options repeated.

The Managed Agents toolset `agent_toolset_20260401` on Claude Platform has two layers that spare him this. `default_config` holds toolset-wide settings such as `enabled` and `permission_policy`. The `configs` list sets individual tools, each picked out by `name`. In Python, this entry goes in the `tools` list of `client.beta.agents.create` (beta namespace):

```python
{
    "type": "agent_toolset_20260401",
    "default_config": {"enabled": True, "permission_policy": {"type": "auto"}},
    "configs": [
        {"name": "web_fetch", "enabled": False},
        {"name": "web_search", "enabled": False},
    ],
}
```

Here the default turns the toolset on with the `auto` policy, where a call can pause for approval. The two named entries then disable `web_fetch` and `web_search`.